A subagent starts without any view of what the coordinator agent has discussed. That isolation holds in every Claude Managed Agents multiagent session (beta), where agents share one container and filesystem but each has its own thread and conversation history. The delegated task must therefore be self-contained, supplying the file paths to work on, the constraints to respect, and the format in which the report should come back.